**`five_hour` and `seven_day` in the Claude Code status line JSON**

`five_hour` and `seven_day` are the two windows that the `rate_limits` object can contain for claude.ai subscribers (Pro, Max, and Ultra). The first is a rolling window and the second is a weekly one. Claude Code passes them in the JSON on stdin to a status line script, which draws the bar at the bottom of the interface. `rate_limits` appears only after the first API response. A Node.js script reads them so:

```javascript
const fiveH = data.rate_limits?.five_hour?.used_percentage;
const week = data.rate_limits?.seven_day?.used_percentage;
```